A developer using the Zoom Video SDK for Windows can either have the SDK render a participant's picture or receive the raw frames. SDK rendering goes through an `IZoomVideoSDKCanvas*`, returned by `GetVideoCanvas()` for video and `GetShareCanvas()` for shared content. Raw access goes through an `IZoomVideoSDKRawDataPipe*`, returned by `GetVideoPipe()` for raw YUV video frames and `GetSharePipe()` for raw share frames. According to the Windows API reference in the Zoom plugin of Anthropic's knowledge-work-plugins repository, these four getters are methods of `IZoomVideoSDKUser`.

```
GetVideoCanvas() → IZoomVideoSDKCanvas*
GetShareCanvas() → IZoomVideoSDKCanvas*
GetVideoPipe()   → IZoomVideoSDKRawDataPipe*
GetSharePipe()   → IZoomVideoSDKRawDataPipe*
```